A nutrition blogger wants to repeat a claim about a popular diet, but she worries that a checking tool will only collect articles that agree with it. She also wants real studies behind the answer, not just other blogs.

The `/fact-check` command of the research agent in Anthropic's claude-agent-sdk-demos repository addresses both worries in its second step, source search. For each factual component of the claim, it tells Claude to do three things. It should find primary sources, which the command illustrates as official data and academic papers. It should find secondary sources, illustrated as reputable journalism. And it should look for counter-evidence, meaning material that cuts against the claim.

The search is set up per component, so a claim with several facts in it calls for all three kinds of looking on each fact.